# Sending a subagent back to work

When a Claude Code subagent finishes responding before its job is done, a hook can keep it going and tell it what remains. The message reaches the subagent itself. One route is a `decision` of `"block"` paired with a `reason`. The other is `additionalContext` within `hookSpecificOutput`, shown below, where `hookEventName` names the event. Both are outputs of the `SubagentStop` hook and work as they do for Stop hooks.

```json
{"hookSpecificOutput": {"hookEventName": "SubagentStop", "additionalContext": "List the files you examined"}}
```